Running a skill supervised and then running it scheduled saves hours per week, according to Anthropic's guide to Claude Cowork, which labels the step the Level 2 to Level 3 move among its five adoption levels. The example is an Anthropic sales rep who validated every update at first and dropped that check only once enough manual reviews had confirmed Claude's accuracy. What he had built was a Claude Cowork skill that updates Salesforce opportunities automatically after calls, completing all required fields along with the description, use cases, notes and next steps.